A brand manager at a travel agency on a Team plan wants the company's house style to stay the standard choice after the team switches tools, and she asks whether she must set it up again. Often she doesn't. If an organization's default design system moves from standalone Claude Design (claude.ai/design) and is shared with everyone, it also becomes the default design system in Claude.

Two conditions decide the outcome. First, it must arrive shared with everyone, so the agency keeps it published in the standalone version and leaves Organization-wide sharing on during the move; turning that setting on later doesn't share it. Second, the carryover doesn't apply if the organization has already set a default in Claude.